Zapier for Real Estate, a plugin in the Claude marketplace, works real estate leads and deals in three named products: Follow Up Boss, kvCORE and Lofty. Its listing follows those three names with the tasks it covers, which include finding and updating contacts, adding notes and tasks, and texting new leads within minutes. The plugin is meant for agents, teams and brokerages.